A new sales coordinator has been handed a spreadsheet of buyers and asked to check who the contact people are and what each product in the catalog is called. All of it is recorded in Tabs, and she asks a colleague whether Claude could look it up for her.

It can query that data through the Tabs MCP connector, which connects AI assistants to Tabs using the Model Context Protocol. The connector's customer and merchant tools are `customers_get`, `customers_list`, `customers_contacts_list`, `list_merchants` and `merchants_info_get`. Note that the merchant listing tool is named `list_merchants`, with the verb first, unlike the other list tools. For the catalog, the product and item tools are `products_get`, `products_list`, `items_get` and `items_list`. She asks in natural language after connecting Claude to Tabs.